**Zero data retention and plain generation requests**

*I assumed that zero data retention applied the same way to any Claude model I call through the Messages API. Is there a catch?*

There is one. Standard Messages API calls, the ordinary requests that generate Claude responses, are eligible for zero data retention, usually abbreviated ZDR. That eligibility carries a qualification: restrictions apply to the models that Anthropic designates as Covered Models. So the Messages API being ZDR eligible does not mean that every model you call through it is treated identically. Check whether the model in your request is a Covered Model before you rely on ZDR for it.